`with_options()` is a client method in the Anthropic Python SDK that overrides client settings for a single Claude API call. The client itself is not mutated, so its configuration stays as it was for other requests. The example sets a 5-second timeout and 5 retries for one request to `claude-opus-5-6`, chaining `messages.create` onto the method.

```python
client.with_options(timeout=5.0, max_retries=5).messages.create(
    model="claude-opus-5-6",
    max_tokens=1024,
    messages=[{"role": "user", "content": "Hello"}],
)
```